# Troubleshooting Create Plugin Version uploads (Claude Plugins API)

These entries cover `POST /v1/organizations/plugins/{plugin_id}/versions`, the Claude API endpoint that uploads a new version of an organization-owned Plugin.

## The credentials do not work

Check three things. The key travels in the header `Authorization: Bearer $ANTHROPIC_API_KEY`. It has to be an Admin API key, and it needs the `write:plugins` scope. Finally, the organization has to be eligible: the Plugins API is for Claude Enterprise organizations, and it is unavailable both to Claude Platform (Claude Console) organizations and to organizations that have HIPAA readiness enabled.

## The attached files are not read

Look at the name of each form part. The request is `multipart/form-data`, and the endpoint reads only parts named `files[]`.

```bash
# Not read
-F 'files=@/path/to/file'

# Read
-F 'files[]=@/path/to/file'
```

## The upload returned 200, but the response contains a warning

An HTTP 200 status and a content scan warning can arrive together. The response is a PluginVersion object, the stored record of the upload, and its `content_scan` field holds that version's content scan. A successful response can include this:

```json
"content_scan": {
  "assessment": "warn",
  "reason": "credential_exposure",
  "status": "completed"
}
```

Here `status` is `completed`, `assessment` is `warn`, and `reason` is `credential_exposure`. Read the field after each upload instead of relying on the status code alone.

## `content_scan` is null

A null value means that the version has not been scanned. Code that reads `assessment` should test for null first and should not treat null as a clean result.